**I'm new to Claude Cowork. How should I word a request for an analysis so I get what I want? Do I need to spell out every step?**

Brief Claude the way you would brief a capable colleague: give the outcome and the sources, then let it run. Open with the goal, set a clear boundary on the data, and say what the deliverable is and where to save it. For example:

```text
I'm preparing for our board meeting and need to show how our growth
compares to the broader economy.
- Pull our revenue figures from the Q1-Q4 2025 board decks.
- Use Claude in Chrome to open FRED and grab GDP growth and
  inflation for the same quarters.
- Create a chart comparing our revenue growth to these indicators.
- Save the chart and a summary to my desktop folder.
```

Claude builds the analysis and saves the finished file to your computer.